Signing in with the `ant` CLI may appear to have no effect on which credential the Claude SDK uses, and the same can happen after setting up Workload Identity Federation (WIF), the short-lived token method for CI, servers, and clusters. One cause is a key left in the environment. The SDK and the CLI take that key and never search for the sign-in or for WIF. The variable to check is `ANTHROPIC_API_KEY`.